**Q: We've got a routing for this part, but it's for a revision that has since been replaced. My guess is the Claude for Manufacturing quote-build skill won't take hours from it. Correct?**

A: Correct. The quote-build skill holds that a routing for a superseded revision "is not an estimate of anything." It is shown as superseded and never priced from. Only a current-revision routing qualifies for the top rung of the skill's hours ladder, its ranked list of sources for labor hours. Without one, the hours for that operation come from recorded closed-job actuals, else from the confirmed geometry estimate, else from first principles with a note naming what would firm them up.